Whatever causes a Claude Managed Agents (beta) session to go idle, whether a wait for approval or something else, one webhook fires on each occurrence. A session that goes idle three times therefore triggers it three times. Subscribe to it as `session.status_idled`, with a final "d". Drop that letter when you work with the session's event list, where the matching event is called `session.status_idle`.